A Zoom General App built for Realtime Media Streams (RTMS) needs four meeting scopes, according to the RTMS quickstart in the Zoom plugin for Claude. They are added under Scopes → Add Scopes by searching for "rtms":

- `meeting:read:meeting_audio`
- `meeting:read:meeting_video`
- `meeting:read:meeting_transcript`
- `meeting:read:meeting_chat`

If the app uses webinars, it also needs four matching webinar scopes: `webinar:read:webinar_audio`, `webinar:read:webinar_video`, `webinar:read:webinar_transcript` and `webinar:read:webinar_chat`.